A finance analyst keeps a sticky note of model version numbers on his monitor so he can ask Claude in Slack for the newest one, and the note keeps going stale.

He can drop the note. Claude Tag accepts a model family, such as Opus, in place of a specific version when switching models. Typing something like "use the latest Opus here" in the thread makes Claude move to the most recent model in that family among those his organization offers. The result depends on his organization's list, so the model he gets is the newest one available to his company. The reply that acknowledges the switch still names the previous model in its footer; the footer on the reply after that shows which version was picked.